The effort sweep is a way to test the Claude API's effort setting, which decides how many tokens Claude spends on a response. A developer keeps one prompt fixed, sends it once at each effort level that the model offers, and records output tokens, thinking tokens and elapsed time for every call. Lining those figures up shows what each level consumed for that request. Results depend on both the prompt and the Claude model, and the answers themselves need to be read alongside the counts.